**Scope of the Zoom Video SDK command channel**

The Zoom Video SDK command channel, which carries custom messages between participants, is session-scoped. The Linux example in the partner-built Zoom plugin (in Anthropic's knowledge-work-plugins repository) flags this as important: "Command channel is SESSION-SCOPED. It does NOT span across different sessions." Its limitations table repeats the point, giving the channel's scope as "Same session only."